Unconfirmed inline comments get posted directly when a workflow uses Workload Identity Federation instead of an API key, because the classification step does not run. For now that step depends on the `anthropic_api_key` input, which federated workflows are not supposed to set. The feature affected by this limitation is inline comment classification in Claude Code Action, known as `classify_inline_comments`.